**carta-closings-companion**

`carta-closings-companion` is a skill in the Carta Investors plugin on the Claude marketplace that lets a user work a fund's closings from chat. Its example prompts include "show closing contacts for {fund}", "who are the prospects on {fund}?", "which LPs have countersigned?" and "what have LPs entered so far", where LPs are limited partners. A user can also ask it to invite an investor to subscribe.